`headers` and `headersHelper` on a plugin's entry authenticate the download of a plugin that has an `archive` source in an inline Claude Code marketplace, meaning one declared with a `settings` source in `extraKnownMarketplaces`. Use `headers` for fixed values and `headersHelper` for a command that prints short-lived ones. Both fields require Claude Code v2.1.238 or later. When the plugin's entry is in project, local or `--add-dir` settings, Claude Code removes request-routing and client-identity headers, such as `Host`, from those you set.